MLflow Skills, a Claude marketplace plugin with 11 specialized skills for AI agent work in Claude Code, includes a dispatcher skill. The dispatcher automatically routes each MLflow request to the right specialist skill. Because of this routing, the listing tells users to ask Claude to work with MLflow naturally, for example by typing "set up MLflow for my project". The plugin requires MLflow 3.8+.